**On my work machine, Claude Code won't take a marketplace git address and says it `is blocked by enterprise policy`. I figured I'd mistyped the URL, so I've been reformatting it. Is this the same as an invalid URL error?**

These are two separate refusals. The wording `is blocked by enterprise policy` means the refusal comes from your organization's settings. `Invalid git URL` is the message Claude Code gives when its own check of a git address fails, either because the protocol is unsupported or because git could read the address as a different server or folder than shown. Rewriting the address is the fix for `Invalid git URL`; your message points to your organization's settings instead.